**Lesson: the neighbors of a system message in a Claude Messages API conversation**

In the Messages API, a mid-conversation system message is an entry with `role` `"system"` that you append to `messages` at the spot where its instruction should begin to apply. The feature works on select models, Claude Opus 5.5 among them. Whether the API accepts the entry depends on what stands on either side of it.

Consider this valid `messages` array in JSON:

```json
[
  {"role": "user", "content": "Plan three days in Lisbon."},
  {"role": "assistant", "content": "Day one begins in Alfama."},
  {"role": "user", "content": "Now add a fourth day."},
  {"role": "system", "content": "From here on, give distances in miles."}
]
```

The last entry carries content, a term that covers `text`, `tool_addition` and `tool_removal` blocks. Such a message has to pass three checks, and failing any one of them produces a 400 error.

1. The entry before it is a `user` turn, which may hold `tool_result` blocks, or an `assistant` turn that ends in a server tool result.
2. The entry after it is an `assistant` turn, or nothing follows it.
3. It does not separate a `tool_use` block from the matching `tool_result`.

Index 0 is closed to a content-carrying system message. A rule that should govern the itinerary from its opening line belongs in the top-level `system` field of the request.

Several `system` entries in a row count as one unit. Once a single member of the run carries content, the placement rules apply to the whole run, so the checks look at what precedes the group and what follows it.

*Exercise.* Move the system entry between the assistant reply and "Now add a fourth day." Two checks now fail: an ordinary `assistant` turn precedes it, and a `user` turn follows it.